**`suggest_patches: later` in the Claude Security workflow**

`suggest_patches: later` makes the sample workflow of the Claude Security plugin for Claude Code draft its fixes in a second job, `claude-security-fixes`, while `"false"` leaves fixes out. That job repeats the same steps with the first job's `report` output and posts a second review, about 9 to 13 minutes after the first on a small pull request. AI agents write each suggested fix, so review it before committing it.

```yaml
suggest_patches: later
report: ${{ needs.claude-security.outputs.report }}
```